**Two YAML habits that break an MCP tunnel route table**

One habit is writing the routes as a sequence of dash-prefixed items; the other is dropping the port because the scheme seems to imply it. Neither fits the proxy used by MCP tunnels on Claude Platform (research preview). A value such as `https://10.0.0.5` lacks the mandatory port and has to be written like `https://10.0.0.5:443`, following `scheme://host:port` exactly. The field holding these values, `routes`, is a flat `map[string]string` that pairs each hostname or subdomain directly with one URL string.